**Briefing: the command, skill, agent and settings file behind brand discovery**

**What it is.** `/brand-voice:discover-brand` is a slash command in Brand Voice, a Claude Cowork plugin from Tribe AI. It is found in GitHub's anthropics/knowledge-work-plugins repository at `partner-built/brand-voice/commands/discover-brand.md`. Its job is to look through a user's connected enterprise platforms for brand materials and return a discovery report.

**The parts involved.** The command directs Claude to follow the discover-brand skill, a set of instructions with six steps. The search itself is handed to the discover-brand agent, which works autonomously through 4 phases. A local file, `.claude/brand-voice.local.md`, supplies the plugin's settings, including company name, enabled platforms and search depth.

**How the work divides.** Three steps come before the agent starts. Claude reads the settings file, validates platform coverage, and briefly confirms scope with the user by asking which platforms to use and whether transcripts should be included. The fourth step is the delegation to the agent. In the last two steps, Claude presents the discovery report and offers next steps.

**Where the user takes part.** The user is consulted at the scope confirmation and again after the report, which sets out sources, brand elements, conflicts and open questions. At that point the choices are to generate guidelines, resolve open questions, save the report or expand the search.